**Decision guide: when the payroll source gets in the way**

The payroll-prep skill in Anthropic's small-business plugin tells Claude how to respond when a connected payroll system cannot simply stage a run.

**Did Gusto report blockers?** `list_payroll_blockers` is called before anything is built. Explain each blocker plainly, covering its meaning, who fixes it and where. Then keep going, because blockers route the work and do not end it. Build and validate the run, and deliver a run sheet carrying the blocker list.

- "check payments unsupported": the company pays by paper check, which the integration cannot stage. The owner runs that part in Gusto directly.
- "bank account not connected via Plaid": the owner connects the bank in Gusto's settings.
- "hourly employees unsupported": this can block at the account level even for a salaried-only run.

**Is Gusto connected but not delivering?** If the company reports a headcount yet `list_employees` or `list_pay_schedules` comes back empty, or the blockers call errors, stop staging. A green connection badge is not proof of data. Say so in one line and offer the spreadsheet path. An empty source is a data gap.

**Does QuickBooks Payroll contradict itself?** `qbo_payroll_get_company_payroll_readiness` may answer `has_employees: false` and `run_payroll_ready: false` while `qbo_payroll_get_employees` returns employees for the same company. That is a tool defect. Use the employee list as the roster, stage nothing while readiness says not ready, give the owner both numbers, and produce a run sheet to key into QuickBooks Payroll.

**Is neither system connected?** Accept a spreadsheet, a CSV or a photo of a paper timesheet. This path is fully supported, and a validated run sheet that the owner enters into their payroll provider is a complete outcome.